**Q: We're moving Claude Code from personal subscriptions to a cloud provider, and I'm nervous that our hooks, skills and CLAUDE.md setup will stop working. What survives the move?**

All three survive. These Claude Code features work on every provider:

- The CLI and the Agent SDK
- The VS Code and JetBrains extensions
- Subagents, hooks, commands, and skills
- CLAUDE.md memory, plugins, and MCP servers
- Checkpoints, sandboxing, and Workflows
- OpenTelemetry metrics and the managed settings file

Three of them have provider-specific differences to check: MCP servers, subagents, and commands. For instance, MCP connectors from claude.ai load only while your claude.ai subscription is the active authentication method, and `/design-sync` and `/import` are unavailable on cloud providers.